**What's the recommended way to deal with `archiveEmail` failing inside my handler? I assumed the framework took care of it.**

Handle it yourself. In the Claude Agent SDK email-agent demo, the listeners manager catches and logs a failed handler, but handlers should catch errors from context methods on their own. Context methods are the actions on the `ListenerContext` object, such as archiving or notifying. Wrap them in try-catch in your TypeScript handler:

```typescript
try {
  await context.archiveEmail(email.messageId);
  await context.notify("Email archived successfully");
} catch (error) {
  console.error("Failed to archive email:", error);
  await context.notify("Failed to archive email", { priority: "low" });
}
```

The catch block logs the error and also tells the user about the failure with a low-priority notification.